In a Zoom meeting embedded through the Web SDK, control of the AI Companion features (Zoom's AI tools such as meeting summaries) rests with meeting settings, and the SDK honours what is configured for the account and for the individual meeting. That is how the Zoom plugin's AI Companion Integration guide, in anthropics/knowledge-work-plugins, describes it. To find out whether AI Companion is available, the guide has the web app call `ZoomMtg.getAICompanionStatus()`.

```javascript
// Check if AI Companion is available
const aiCompanionStatus = ZoomMtg.getAICompanionStatus();
```